`use-case-triage` is a skill in the ai-governance-legal plugin, part of Anthropic's claude-for-legal GitHub repository. It takes a proposed AI use case and classifies it against the team's use case registry, kept in the team's practice profile, as approved, conditional or not approved. Alongside the classification it produces the required conditions and next steps. It also flags cross-plugin handoffs, meaning points where privacy counsel or product counsel should be brought in. Like every output of the plugin, the result is a draft for attorney review and not a legal conclusion.